**New to the Compliance API. If someone renames a Claude Design project or edits its description, what shows up? And why is `project_type` usually empty there?**

Metadata edits appear in the feed at `GET /v1/compliance/activities` as `design_project_updated`. The optional `updated_fields` array lists the names of the fields that changed, such as "name", "description", "project_type" or "design_systems". A rename would therefore list "name".

On this activity, `project_type` is present only when the update changed the project's type. In that case it holds the type after the update: "project", "template" or "design_system". An update that only renames the project or edits its description leaves the type alone, which explains why you see no value on those events.